An HR software vendor plans to switch off agent-written background scripts across its server. A nightly report and a mobile client both depend on existing agents, and neither should break.

The feature is dynamic workflows (beta) in self-hosted Claude Managed Agents, where an agent writes a script that starts many agents. While it is off, no session can be started with an agent that still has workflows. The agents therefore need preparation first:

1. List the agents and find those with multiagent type `multiagent_20261001`. Their owners turn workflows off in each agent's workflow settings.
2. Check whether a scheduled deployment or a client uses an earlier version of one of those agents. If so, ask its creator to switch to the new version.

After that, the vendor can set `enabled: false` under `workflows:` in the settings file and apply the change.